**The core and raw data classes of the Zoom Video SDK for Linux**

The Zoom plugin is a partner-built Claude plugin kept in the anthropics/knowledge-work-plugins GitHub repository. Its video-sdk skill contains an API reference for the Zoom Video SDK for Linux, which sorts the SDK's classes into categories and names https://marketplacefront.zoom.us/sdk/custom/linux/ as the origin of its information. The first two categories are the core SDK and the raw data interfaces.

Five classes form the core. `IZoomVideoSDK` is the main singleton object, meaning a single shared instance, and it covers session creation, callbacks and features. `IZoomVideoSDKSession` is the interface for session information, and `IZoomVideoSDKDelegate` carries the event callbacks for session events. Users are covered by two classes: `IZoomVideoSDKUser` is the user object interface, while `IZoomVideoSDKUserHelper` is the helper for user management.

The raw data interfaces deal with audio and video data directly. Audio has one handler, `AudioRawData`, and its format is PCM. Video data is YUV in the I420 format, handled by `YUVRawDataI420`. Two related classes accompany it: `YUVProcessDataI420` holds YUV processing data, and `IYUVRawDataI420Converter` is the I420 YUV converter.

A pipe and a sink complete the raw data category. `IZoomVideoSDKRawDataPipe` is the raw data pipe, and it serves both video and share, where share refers to screen sharing content. Its counterpart `IZoomVideoSDKRawDataPipeDelegate` is the raw data sink for the same two kinds of data. The names differ only by the `Delegate` suffix, so the suffix is what tells the sink from the pipe.